A real-estate team has two Claude projects that use the same hosted listings tool server. One is a chat widget that makes individual API calls, and the other is an agent on Managed Agents. A developer tries to reuse the widget's setup for the agent and is unsure where the server's token belongs.

Connecting to a Model Context Protocol (MCP) server works differently in the two products. In the Messages API, the beta MCP connector is configured on each request: the widget passes `mcp_servers` and a matching `mcp_toolset` in `tools` every time. In Managed Agents, the MCP servers are declared on the agent. Each session then supplies credentials by referencing a vault, which keeps secrets out of the agent definition. The listings token for the agent belongs in a vault that its sessions reference.